Noor, a site reliability engineer at a travel startup, has three questions about an identity provider registered with Anthropic. How many times in a row has fetching its signing keys failed? When did a fetch last work? When is the next attempt?

The Anthropic Terraform provider (public beta) exposes all three on the `anthropic_federation_issuer` resource, inside the read-only `poll_status` attribute, which holds the live state of Anthropic's JWKS (JSON Web Key Set) polling for the issuer:

- `consecutive_failures` (Number) counts consecutive fetch failures since the last success.
- `last_fetched_at` (String) records when the last successful fetch completed.
- `next_poll_at` (String) gives the time for which the next fetch is scheduled, and it is null if polling is paused.

If Noor sees several failures and a null `next_poll_at`, polling for that issuer is paused and no fetch is scheduled.